**How to Start Using the Taplio Plugin for Claude**

Taplio is a plugin for running a LinkedIn account from a chat with Claude. These steps follow what Taplio says about it on the Claude marketplace.

**1. Check the account.** You need a Taplio account, and its plan must include API access. Your LinkedIn has to be connected to it.

**2. Ask in plain language.** Taplio offers three sample requests that show the range of what you can say:

- "Turn my newsletter into a post and queue it for tomorrow morning."
- "Find three hooks that are working in my niche and draft each one."
- "How did my posts do this month, and what should I do next?"

The first reworks existing writing and schedules it, the second pairs research with drafting, and the third asks for results and advice.

**3. Add an image or video without leaving the chat.** Claude opens a panel in the conversation. It shows the media library you have already built, or a drop zone for a new file. According to Taplio, the media lands straight on the draft.

**4. Decide what happens to the draft.** One option is to let it wait for you in Taplio. The other is to ask Claude to schedule it. Taplio states the rule that governs both paths this way: "Nothing reaches LinkedIn until you grant Claude permission to schedule or publish."